# Worked example: approving Claude's Microsoft 365 connector with no Claude account

Priya is the Microsoft Entra Global Administrator at her company and has no Claude account. She has been asked to approve the Microsoft 365 connector for the tenant, her company's organization in Microsoft Entra. The connector relies on two apps in the tenant, **M365 MCP Client for Claude** and **M365 MCP Server for Claude**, and she has to add and approve both.

She starts by signing in to Microsoft Graph Explorer. Her requests will need the `Application.ReadWrite.All` permission, so she consents to it there before sending anything. The first request adds the client app:

```http
POST https://graph.microsoft.com/v1.0/servicePrincipals

{"appId": "08ad6f98-a4f8-4635-bb8d-f1a3044760f0"}
```

A second request to the same endpoint adds the server app:

```http
POST https://graph.microsoft.com/v1.0/servicePrincipals

{"appId": "07c030f6-5743-41b7-ba00-0a6e85f37c17"}
```

With both apps added, she copies the Directory (tenant) ID from **Entra admin center > Overview** and puts it in place of `YOUR_TENANT_ID` in two admin consent links. The client link comes first:

```text
https://login.microsoftonline.com/YOUR_TENANT_ID/adminconsent?client_id=08ad6f98-a4f8-4635-bb8d-f1a3044760f0
```

The server link follows:

```text
https://login.microsoftonline.com/YOUR_TENANT_ID/adminconsent?client_id=07c030f6-5743-41b7-ba00-0a6e85f37c17
```

She opens each in her browser. The consent screen shows every permission the connector asks for, and the list includes the permissions that let Claude change content. Priya reads through them and selects **Accept** once for each app. She checks each result in the address bar, looking for `admin_consent=True` and no `error` parameter, and then tells the Claude organization's Owner that people can connect.